Nothing about outcomes takes effect in the middle of a turn when a Claude Managed Agents session uses async tools. An evaluation is deferred to the end of the turn, and an outcome defined during `running` is deferred likewise. A session at `requires_action` does not defer the definition: it rejects it with a 400 error. The event that defines an outcome, and that is subject to these rules in the Managed Agents beta, is `user.define_outcome`.